Owen's team has registered a storage bucket with its Claude organization and wants to decide, for each new project area, where retained data and conversation copies end up and whether people at Anthropic review it. His first draft fills the unused options with `null`.

The Claude API handles this through `inference_data_privacy` in Create Workspace (`POST /v1/organizations/workspaces`, beta organization API). Its sub-fields are `human_review`, `safeguards_storage` (data retained by Anthropic's safeguards systems) and `transcripts_storage` (transcript copies). It requires `efs-2026-10-01` in the `anthropic-beta` header, and neither the field nor those sub-fields can be null, so Owen omits what he doesn't set.

```http
POST /v1/organizations/workspaces
anthropic-beta: efs-2026-10-01

{"name": "Support", "inference_data_privacy": {"transcripts_storage": {"type": "internal"}}}
```

He authenticates with an OAuth token or an API key belonging to a user or service account.